**I treat 404 on a retried DELETE as "done" everywhere. Any catch in the Claude Tag API?**

One, and it involves credentials. In general your rule holds for this beta API, which is open to Claude Enterprise organizations only: if a `DELETE` returns `503` and the resend returns `404`, the resource is already gone.

A credential in a Claude Tag Bundle can return `404` while it still exists, because it gets another ID when a person replaces its secret in claude.ai. Your request may be pointing at the old ID. Before recording the deletion, list the Bundle's credentials and look for one with the same name and hosts. A match means the credential lives on under a new ID.